Several detection methods running in sequence form the strongest level of screening for an AI agent's inputs. The layers include AI-based classifiers trained on adversarial examples and spotlighting techniques, which clearly delimit untrusted content. In Anthropic's guide "Zero Trust for AI agents", this combination is named "Multi-layer validation with constitutional classifiers and spotlighting", and it is the Advanced tier of input sanitization, above Foundation and Enterprise.